**Q: My bookkeeping notes all live in Notion, and my business partner likes Canva. Can the tax skill in Anthropic's small-business plugin put the packet there, and what happens if we haven't hooked those up yet?**

The tax-season-organizer skill supports both, going by the owner's stored output preference. With a notion preference, Claude is told to create a Notion page through the connector, in a named destination, and never to overwrite. With a canva preference, it creates a Canva Doc through the Canva connector: a new design on each run, named with the date, with tables turned into lists. The docx and md preferences produce the same content as a DOCX or markdown file.

If Notion or Canva is not connected, the skill has Claude fall back to the visual artifact, an HTML page in the house style, and say that the missing connection is the reason.